For work on a product catalog's attributes and schema, the Merchkit plugin for Claude offers tools whose names begin with create, get, list and update, in matching pairs. The create pair is `create_attribute` and `create_attribute_class`, and the get pair is `get_attribute` and `get_attribute_class`. Listing is covered by `list_attributes` and `list_attribute_classes`, while the update pair is `update_attribute` and `update_attribute_class`.